The example evaluator output format in the Claude Cookbook evaluator-optimizer recipe (December 2024) has two XML tags. `<evaluation>` comes first and holds one of three verdicts: PASS, NEEDS_IMPROVEMENT or FAIL. `<feedback>` follows and explains what needs improvement and why. The evaluator, the LLM call that reviews the generator's response, is asked to reply concisely in this shape:

```text
<evaluation>PASS, NEEDS_IMPROVEMENT, or FAIL</evaluation>
<feedback>
What needs improvement and why.
</feedback>
```